**Stopping, seen from the host and from the container**

When Python code runs both ends of a sandbox-per-session setup in Claude Managed Agents (beta), each end contains a line about stopping.

On the host, the line is an argument to the poller, the SDK loop that claims sessions from the self-hosted environment's queue. Here `launch_container` is your function that starts a sandbox.

```python
async with AsyncAnthropic(auth_token=environment_key) as client:
    async for work in client.beta.environments.work.poller(
        environment_id=environment_id,
        environment_key=environment_key,
        auto_stop=False,
    ):
        await launch_container(work)
```

With `auto_stop=False`, the launched sandbox owns the stop call. The two variables are read from `ANTHROPIC_ENVIRONMENT_KEY` and `ANTHROPIC_ENVIRONMENT_ID`, and the key is never forwarded into the sandbox.

In the container, the line is a signal handler. `EnvironmentWorker` comes from `anthropic.lib.environments`, and `client` is an `AsyncAnthropic()` instance.

```python
worker = EnvironmentWorker(client, workdir="/workspace")
task = asyncio.create_task(worker.handle_item())
loop = asyncio.get_running_loop()
for signum in (signal.SIGINT, signal.SIGTERM):
    loop.add_signal_handler(signum, task.cancel)
with contextlib.suppress(asyncio.CancelledError):
    await task
```

The worker runs as a task so that either signal can cancel it. Canceling at container stop gives the worker its chance to upload memory files that changed and to remove the store directories before exiting. The `suppress` block absorbs the `CancelledError` from the awaited task.

Those memory stores depend on the credential that your launcher forwards. A claimed work item can carry a `secret` (C# and Go: `Secret`) that Anthropic issues for the session. The worker authenticates with it and cannot mount memory stores without it. Send it as `ANTHROPIC_WORK_SECRET` to the one sandbox serving that session, and keep it out of logs on both ends.